**Q: Haiku 4.5 and Sonnet 4.5 are the same generation, so one migration plan for Claude Sonnet 5.6 covers both, right?**

Almost. The Messages API checklists for those two starting models differ in a single item. The Claude Haiku 4.5 list tells you to replace any advisor that Claude Sonnet 5.6 rejects and to expect encrypted advice. The Claude Sonnet 4.5 list has no advisor step.

The remaining items match. Both lists have you replace assistant prefills, where your request supplies the start of the assistant's reply, and both have you replace the `output_format` parameter. Neither list includes the step that limits batch requests to 128,000 output tokens. You can write one shared plan and mark the advisor item as applying only to the Claude Haiku 4.5 code.